Halfway through swapping in a fresh signing key, an operator at a bike-share company adds the new public key to the server's config and restarts. He then fetches the public key list from the company's web host. The new key is missing, and tokens are still signed with the old one.

Both results are expected in self-hosted Claude Managed Agents. The setting `agent_identity.published_key_files` (environment variable `CMA_AGENT_IDENTITY__PUBLISHED_KEY_FILES`) lists the paths of extra PEM public keys for the key set, and it is the setting to use when rotating the signing key. Listing a key there doesn't make the server sign with it. The signing key comes from `key_file`, `key_secret`, or `kms_key`.

The list also doesn't travel to the web host automatically. He has to give it to `export-issuer` and publish that command's files again before the host serves the added key.